A junior associate drafting his first privacy assessment is told his risk list is too vague, but nobody has shown him what a good entry looks like. The pia-generation skill in Anthropic's privacy-legal plugin pairs three bad Privacy Impact Assessment (PIA) risks with better ones. "Data breach" applies to everything and says nothing; a better version describes location history that support staff can reach through the admin panel without audit logging, so a malicious insider could track a user undetected. "Non-compliance with GDPR" is circular, because the PIA is supposed to assess compliance; the fix is to name the specific article and the gap. "Users might not like it" is vague; the stronger entry is "Users who opted out of marketing may still receive this because the opt-out flag isn't checked in this flow."